Customers who talk to several human support agents might encounter several different communication styles. A business that wants its tone and values to come through the same way each time can give Claude instructions to represent them consistently. Wanting this uniformity, called a consistent brand voice, is one of the key signs that Claude is a good choice for portions of a customer support process.